**Frequently asked questions: file names, strings and list pages (Anthropic Go SDK)**

*I passed the result of `os.Open("/data/exports/march.json")` straight in as the upload parameter. Which name goes out?*
The multipart file name is `march.json`. A file returned by `os.Open()` has a `Name()` method, and the Anthropic Go SDK keeps only the portion of the path that follows the last `/`.

*Must my content be on disk first?*
No. Upload parameters have the type `io.Reader`, so text held in memory qualifies:

```go
fileMetadata, err := client.Files.Upload(context.TODO(), anthropic.FileUploadParams{
	File: anthropic.File(strings.NewReader("my file contents"), "custom-name.json", "application/json"),
})
if err != nil {
	panic(err)
}
fmt.Println(fileMetadata.ID)
```

The `anthropic.File()` wrapper supplies a name and content type for the string, and the file's ID is in `fileMetadata.ID`.

*Why did `.List()` give me only some of my message batches?*
List endpoints in the Claude API are paginated, and a `.List()` method fetches one page. It returns a standard response object with helper methods such as `.GetNextPage()`. The `.ListAutoPaging()` methods are the alternative: they hand back an iterator over every page's items and request more pages when needed.

*How do I step through pages myself?*

```go
page, err := client.Messages.Batches.List(context.TODO(), anthropic.MessageBatchListParams{
	Limit: anthropic.Int(20),
})
for page != nil {
	for _, batch := range page.Data {
		fmt.Println(batch.ID)
	}
	page, err = page.GetNextPage()
}
if err != nil {
	panic(err.Error())
}
```

Each page's items live in `page.Data`, the loop continues while `page` is non-nil, and `err` is examined once the loop has finished.